Capitec, the South African bank, now leads with AI-driven prototypes instead of complex business requirements documents, according to Group CIO Andrew Baker. He framed the underlying issue this way: "Half the problem of an organization is context transfer." Marketing arrives with a prototype built in five hours with Claude, which lets Baker see exactly what the team means. HR brought him its idea for performance insights as a working heat map rather than a requirements document.